The canva-creator skill in Anthropic's small-business plugin lists "No publishing" among its approval gates. Every social post it places in HubSpot is staged with `status` set to `SCHEDULED` and never to `PUBLISHED`. The owner controls go-live, and the final summary tells them: "They'll go out as scheduled — you can cancel or edit any post in HubSpot."